Sometimes a colleague should also see the morning prep notes or the Friday recap that Claude posts on a schedule, and a direct message can't serve that purpose since nobody else can read it. The answer in Claude Tag is to work from your own channel: run those routines in a channel with just you and Claude, where anyone you invite can read what gets posted.